A game studio's build assistant acknowledges slow tool calls right away and sends the outcome afterward. One request gets rejected, although the developer confirmed in the Claude Models API that `async_tools.supported` is `true` for the model.

Async tools are the Claude Platform feature behind this pattern. A `false` flag means that requests containing the `wait_20261101` tool, or a `tool_result` block with `status: "running"`, return a 400 error. A `true` flag only establishes that the model supports the feature, and the API can still turn down such a request for a different reason.

Two examples of such reasons are a call that can't be async and an organization that has HIPAA readiness enabled. When debugging, the developer can check whether the particular call is eligible to be async and whether that organization setting is on.